# How to set up Claude Models on Google Cloud (Anthropic managed) in the Enterprise Admin Console

Claude Models on Google Cloud (Anthropic managed) is the Claude API, operated by Anthropic and billed through Google Cloud. Organizations that use the Enterprise Admin Console enter the connection for Claude Desktop on 3P there instead of exporting a configuration file from the app.

**Prepare**

1. Check whether the console also manages Claude Code outside Claude Desktop or Claude for Microsoft 365. Neither works through this connection.
2. Update every device to Claude Desktop 19.9903.0 or later. In-app Google sign-in needs 19.28495.1 or later.
3. In your firewall, allow the hosts on the **Google Cloud (Anthropic managed)** tab under Inference provider hosts.
4. Set up your authentication method and test the connection in the app on a device that the console doesn't manage.

**Configure**

5. On claude.ai, switch to your deployment's organization and open **Organization settings > Desktop 3P > Connection**.
6. Set **Inference provider** to **Claude Models on Google Cloud (Anthropic managed)**, then fill in **Google Cloud project ID** and **Claude workspace ID**.
7. Set **Credential kind** and its fields to match your test. For gcloud sign-in, **GCP credentials file path** must be empty. For a credentials file, the path must exist on every device. If a helper script runs on both macOS and Windows devices, the Windows path goes in **Helper script (Windows)**.
8. Unless you use a helper script, add at least one full model ID under **Models**, such as `claude-sonnet-5-5`. Changing the provider clears the **Models** settings, so with any method, re-enter the settings you still want and update any permission policy that selects models.
9. Click **Save changes**, then onboard your users.